# Case study: a morning in a Cowork project with the project coordinator

Priya's company deploys Claude Desktop with its own model provider, has turned on the project coordinator, and has set up the Google Drive connector. With the coordinator, her Cowork project has a chat in which Claude starts threads to carry out the work.

Her launch material is in Google Drive, and all three conditions for adding it to a project on her computer are met. She opens **Context** on the project's page, selects **+**, and chooses **Add a Google Drive folder**; **Add a Google Drive file** would add a single file. The project stores a link and no copy, and Claude opens the folder with Google Drive.

She asks for a launch brief. Claude shows a card asking whether to organize it by region or by product. She could reply in the chat but selects an option, and that first answer is the one that counts. Work that didn't hinge on the choice had continued while the card waited.

A thread writes the brief as a Google Doc. Because the document lives elsewhere, Priya gets a card with a link to it, and the document is also listed under **Context**.

After the thread's report, Claude starts the next thread on its own. It would have asked first if her organization had turned off Auto mode. The new thread still asks about its own steps as its permission mode says.

Later Claude drafts a message to her team on a card. Priya selects **Not now**, which puts the draft aside. With her next message, Claude is told not to send it unless she asks for that.